**Impersonation and overly broad access in Managed Agents 0.20.0**

Access control needs two reviews when self-hosted Claude Managed Agents moves to 0.20.0. If you run your own authorization service and leave its rules and your settings unchanged, the server fails to start or the rules permit more than you meant. If a service of yours relies on session metadata carried in headers or agent tokens, a caller can set that metadata to pass as another person. The role able to do this in 0.20.0 is `developer`, so limit it to trusted people.